Why might one person be able to read another person's memories once self-hosted Claude Managed Agents runs 0.20.0? In a deployment where a custom authorization service stands in for the built-in roles, a broad grant covering all `list` actions has that effect on this release. To keep access unchanged, go through the service ahead of the server upgrade and check each rule that matches actions by a pattern.